# Troubleshooting the catalog in an Agent Skills integration

These entries are for developers adding Agent Skills support to an agent. The catalog is the list of skill names and descriptions that the agent shows to the model.

**Turns are wasted on skills that get refused.**
Check whether the agent lists every skill and blocks some only at activation time. Skills that the model can't use should be hidden from the catalog entirely. Typical candidates are skills that the user disabled in settings, skills that a permission system denies, and skills that opted out of model-driven activation, for example with a `disable-model-invocation` flag.

**A relative path such as `scripts/evaluate.py` doesn't resolve.**
Look first for the `location` field, the path to `SKILL.md`, in the catalog entry. It gives the model the base path for relative references and is also what enables file-read activation. Leave it out only when a dedicated activation tool reports the skill directory path in its result.

With file-read activation, check the instruction block beside the catalog next. It should tell the model to load the `SKILL.md` at the listed location with its file-read tool when a task matches a description, to resolve relative paths against the skill's directory (the parent of `SKILL.md`), and to use absolute paths in tool calls.

**The session is confused about skills although none are installed.**
See whether the agent still sends an empty `<available_skills/>` block, the behavioral instructions, or a skill tool with no valid options. When no skills are discovered, all of these should be absent.